# Memo to the product manager: our trial tier and Linked billing

We plan to pay for trial usage ourselves and bill paying customers through Linked billing, the Claude Platform OAuth feature that charges Claude API requests to a customer's Claude organization. It is in beta, so endpoints and behavior can change.

**Trial requests.** The payer is chosen per request. We can cover one by omitting `billing_policy`, in which case the `user-profiles-billing-2026-10-01` beta header is optional, or by sending `{"type": "billing_policy", "bill_to": "self"}`, which requires that header. In both cases we keep the customer's user profile ID in the `anthropic-user-profile-id` header. This plan fails if Anthropic has limited our organization to billing customers, since such requests are then refused with `linked_billing_required`.

**Reading the reports.** On our User profiles page in the Claude Console (https://platform.claude.com/customers/user-profiles), a customer-billed request adds to **Requests** and **Tokens** but not to **Your spend**. Rising token counts beside flat spend are expected once a customer starts paying.

**What the upgrade screen must say.**

- The person approving needs the Admin or Billing role in the customer's Claude organization.
- The name of the product account being linked goes right beside the button.
- Customers should check the Claude account that the approval page displays.
- They are billed only for Claude usage that they and their users cause in our product.

**Order of work.** Engineering first links a test customer, a second Claude organization of ours, and confirms both the link and the bill. That test spends real money from the test organization. Publishing the OAuth app comes after the test passes, and customers can link it from then on.